Turning a yes-or-no answer into a tool decision takes one ternary expression in a Claude Managed Agents TypeScript client. The answer may come from a person or from the application's own rule, and with no one attending it should be no. The developer wraps that logic in a function, here named `approve()`. While iterating the session stream with `for await`, the client passes it each tool-use event whose `evaluated_permission` is `'ask'`, then delivers the outcome through `client.beta.sessions.events.send()`:

```ts
await client.beta.sessions.events.send(session.id, {
  events: [{
    type: 'user.tool_confirmation',
    tool_use_id: event.id,
    result: (await approve(event)) ? 'allow' : 'deny',
  }],
})
```